Moving a nightly job to the Batch API, or adding prompt caching to it, changes the rates that apply. On Claude Fable 5.1, the Batch API takes 50% off input and output, a 5-minute cache write costs $12.50 per million tokens, and a 1-hour cache write costs $20 per million tokens. Cache read prices differ from model to model, so a comparison with another Claude model needs that model's own rates. Batch discounts and caching rates both appear on Claude Platform's Pricing page: https://platform.claude.com/docs/en/about-claude/pricing.